**New to this: after moving my Claude Design work to Claude, I can't find my folder pages, my template or the way to attach a local folder. Help?**

In a project moved from standalone Claude Design, open the Pages menu and look under All project files for pages in folders and other files. Take care with deleting a page from that menu ("…" next to the page, then "Delete"), since it can't be undone.

Your template arrived like any other project and isn't listed as a template; duplicate it to start from it. Local folders can't be attached on the web, so use Claude for Mac, Claude for Windows or Claude Code for that.